**Q: We'd love to label our Claude API workspaces by team and environment. Is there somewhere to put custom metadata? I was planning keys like `anthropic_team`.**

There is, but pick a different key name. The Update Workspace endpoint of the Claude API's beta organization API (`POST /v1/organizations/workspaces/{workspace_id}`) has an optional `tags` body parameter for user-defined labels. It holds string key-value pairs, and it may also be null. Tag keys may not begin with `anthropic`, which rules out `anthropic_team`. A plain `team` key works.

```json
{
  "tags": {
    "team": "search",
    "environment": "staging",
    "tier": "2"
  }
}
```

Since values are strings, a number such as the tier above is written in quotes.